The finance lead at a delivery business has been asked whether automated support actually shortens the time it takes to close a customer's problem, or whether it only trades speed for mistakes. He wants published figures on both.

Anthropic's customer case study about Lyft reports a number for each. According to the case study, using Claude cut Lyft's customer support resolution time by over 87%, and decision-making accuracy improved by over 30%. The results come from Lyft's AI assistant, built on the Claude Platform, which handles support for riders and drivers. When he cites the figures, he should attribute them to Anthropic's case study of Lyft and keep the word "over," since both are stated as lower bounds: over 87% less time to resolution, and over 30% better accuracy in decisions.